**Answering every call, even when a record is missing**

Imagine a Claude API response that requests two records, one of which the shop's data lacks. Both requests get a reply: the known record returns its text, and the unknown one returns `"Not found"`, as in Anthropic's inventory agent. The replies travel together in one user message (Python SDK):

```python
results = []
for block in response.content:
    if block.type == "tool_use":
        results.append({
            "type": "tool_result",
            "tool_use_id": block.id,
            "content": RECORDS.get(str(block.input["id"]), "Not found"),
        })
messages.append({"role": "user", "content": results})
```

Each reply is a `tool_result` block, paired with its call through `tool_use_id`.